Ingrid's platform group is about to overhaul a Claude Code shortcut used by several teams, some of which will stay on the older release for a while. She wonders how to keep the written guidance useful through the change and afterward.

On maintaining slash command documentation, the plugin-dev plugin's command-development skill makes five recommendations:

1. **Version everything**, to track what changed when.
2. **Deprecate gracefully**, by warning before removing features.
3. **Provide migration guides** that help users upgrade.
4. **Archive old docs**, so that old versions stay accessible.
5. **Review regularly**, to ensure the docs match reality.

Applied to Ingrid's overhaul, this means recording the new version and its changes, announcing any feature removal ahead of time, and writing upgrade steps for the teams that move. The previous docs stay reachable for the teams that have not moved yet, and she sets a recurring review to compare the text with the command's actual behavior.